Priya maintains deployment helpers for her team as a Claude Code plugin. She keeps the version number, the author contact and a reminder to ask each user for a token in a loose notes file, and she wants one place that Claude Code itself reads.

That place is the plugin manifest, a file named `plugin.json` inside the plugin's `.claude-plugin/` directory. It does three jobs. It carries the plugin's metadata. It lists the `userConfig` values, which are the values Claude Code prompts the user for. And it declares any component, such as a command or an agent, that is defined inline or kept outside its default location.

```json
{
  "name": "deploy-tools",
  "version": "1.2.0",
  "author": { "name": "Example Team", "email": "dev@example.com" },
  "userConfig": {
    "api_token": {
      "type": "string",
      "title": "API token",
      "description": "Token for the deployment API",
      "sensitive": true
    }
  }
}
```